**Q: How much cheaper is each agent attempt with a 16k output cap compared with 64k?**

That varies a lot by model. Anthropic's internal repository-task benchmark, a plain Claude API agent loop, recorded these costs per attempt:

| Model | 16,384-token cap | 64,000-token cap | Pricing basis |
| --- | --- | --- | --- |
| Claude Opus 5.5 | $3 USD | $4 USD | List prices |
| Claude Fable 5.1 | $8 USD | $13 USD | As a customer is billed |
| Claude Fable 5.2 | $6 USD | $19 USD | List prices |

These amounts are per attempt, not per solved task. The cheaper attempts also succeeded less often: Claude Opus 5.5 solved 57.6% at the low cap versus 75.6%, and Claude Fable 5.2 about 20% versus 77.4%.